`option.WithOpenTelemetryTracesContentMode(...)` sets the content mode for OpenTelemetry traces in the Anthropic Go SDK. It is a client option, so it goes among the arguments to `anthropic.NewClient`, and its own argument is the mode to use. One such value is `option.OpenTelemetryContentModeContent`, shown here next to an option that passes in a tracer provider.

```go
client := anthropic.NewClient(
    option.WithTracerProvider(provider),
    option.WithOpenTelemetryTracesContentMode(option.OpenTelemetryContentModeContent),
)
```